`inputSchema`, `name`, and `description` are the three Model Context Protocol (MCP) tool fields that carry over when a server's tools are declared on a Claude Managed Agents (beta) agent. Each has a single counterpart on a `custom` tool: `input_schema`, `name`, and `description`. List what the server offers and write one `custom` declaration per tool. When the server splits its tool list across pages, declare the tools from all of them, and make sure the self-hosted sandbox worker lists those same pages.